Messages API and the Claude Managed Agents endpoints are two separate entry points on Claude Platform. The Messages API (`POST /v1/messages`) handles direct model interactions. Claude Managed Agents is used through three beta APIs: Agents (`POST /v1/agents`) for reusable, versioned agent configurations, Sessions (`POST /v1/sessions`) for stateful agent sessions in managed cloud sandboxes, and Environments (`POST /v1/environments`) for sandbox templates.